Permission prompts that keep appearing in Claude Code after you told Claude to stop asking routine questions by changing styles are expected behavior. Which tool calls run without your approval is determined by the permission mode, and selecting the Proactive output style doesn't alter that mode. Proactive reduces Claude's questions about routine decisions, while the prompts for tool calls continue exactly as they did earlier.